`GET /v1/organizations/analytics/usage`, part of Claude Platform's beta Usage and Cost Analytics API, returns `data`, `has_more`, `next_page` and `data_refreshed_at`. Each row in `data` has `starting_at`, `ending_at`, `group` and `usage`. The `usage` object holds the row's token and request counts, as in this example:

```json
{
  "uncached_input_tokens": 1284500,
  "cache_creation": {
    "ephemeral_1h_input_tokens": 0,
    "ephemeral_5m_input_tokens": 215300
  },
  "cache_read_input_tokens": 3200000,
  "output_tokens": 891000,
  "total_tokens": 5590800,
  "server_tool_use": {
    "web_search_requests": 12
  },
  "requests": 4210
}
```